**Why v2.1.341 and auto mode come first**

Claude Code v2.1.341 is the minimum version, on the runner and in the session, for testing whether the server-side classifier review reaches self-hosted sessions. The test command also has to run in auto mode, chosen as **Auto** in the mode dropdown at claude.ai/code. Verifying the session's mode and version is step one whenever the runner's log lacks an `auto mode server check` line, whose text may differ between releases. Self-hosted environments, which run cloud sessions on runners inside your network, are a public beta for Team and Enterprise plans.